**A key kept in another AWS account or region**

Suppose a company keeps its keys in one AWS account and runs its Claude Platform on AWS workspace in another. Attaching such a key as the workspace's customer-managed encryption key fails, and the same happens when the accounts match but the regions differ. A disabled key is refused too, as is one that isn't single-Region. These are the key state and location requirements for CMEK on this platform: enabled, single-Region, and sharing both account and region with the workspace.